The proposing session in an eval hillclimb is the one that decides each new change to the Claude app being tuned. It must not see held-out (test-split) content, and it reads no transcripts itself, so any results page beyond `report.html` is generated by a script. That script offers no protection by its own existence. When the session opens the page to check it, everything the script embedded gets read, held-out material included.